**Returning Python objects for JSON resources and strings for text**

Code that calls a Python client for the Model Context Protocol (MCP) should get parsed Python objects when a server's resource is JSON and ordinary strings when it is plain text. The client achieves this in two steps: it confirms that the resource is text content, then branches on its MIME type. The names involved are `types.TextResourceContents`, `resource.mimeType`, `resource.text` and `json.loads`:

```python
if isinstance(resource, types.TextResourceContents):
    if resource.mimeType == "application/json":
        return json.loads(resource.text)

    return resource.text
```